Dmitri, who maintains a language school's React Native app, has added a JavaScript package for Zoom meetings and assumes that the installation is finished. A colleague asks whether he has touched the iPhone and Android projects at all.

He has more to do. The `zoom-meeting-sdk-react-native` skill, from the partner-built Zoom plugin in Anthropic's repository anthropics/knowledge-work-plugins, states: "You still need native iOS/Android Meeting SDK dependencies configured." The package `@zoom/meetingsdk-react-native` is a JS wrapper, and the iOS/Android SDK layers sit on the other side of a native bridge.

The skill has a guide for each platform. On iOS, `references/ios-setup.md` covers the Podfile and the optional ReplayKit/app group fields. On Android, `references/android-setup.md` covers the Gradle dependency and options mapping. Dmitri can begin with `examples/setup-guide.md`, which deals with installing the package and the platform requirements.